**Q: Fetching one RBAC role via the Claude API: does the ID go in a query string or where?**

The ID goes in the URL path. Get RBAC Role, `GET /v1/organizations/rbac_roles/{rbac_role_id}`, has exactly one path parameter, `rbac_role_id`. It is a string containing the ID of the RBAC Role you want to retrieve.

For a role whose ID is `rbac_role_016J8xVtKpDq3Wy9ZmN2hR4s`, the full URL is:

```
https://api.anthropic.com/v1/organizations/rbac_roles/rbac_role_016J8xVtKpDq3Wy9ZmN2hR4s
```

Use the role's ID there, not a display name such as "Project Editor". This endpoint is part of the RBAC Roles API, so it works only for Claude Enterprise organizations.